**Q: Where can I read in depth about the threat model and sandbox for Claude Desktop, especially when it runs on a third-party provider?**

Anthropic's Trust Center (trust.anthropic.com) has two relevant documents.

The **Claude Cowork Desktop Security Architecture Overview** gives a detailed treatment of the threat model, sandbox boundaries, and data flows. You need to request access to it.

The **Claude Desktop Security Overview (Third-party platforms)** covers architecture, telemetry, and controls specific to Claude Desktop on third-party (3P), the deployment mode that routes all model inference through a provider your organization configures.

For your question, request the first document for the threat model and sandbox, and read the second for the details particular to 3P deployments.